The Data Analyst plugin from Anthropic's anthropics/knowledge-work-plugins repository is installed in two steps. The first command adds that repository as a plugin marketplace. The second installs the plugin named `data` from the marketplace called `knowledge-work-plugins`. They are run in this order:

```
claude plugin marketplace add anthropics/knowledge-work-plugins
claude plugin install data@knowledge-work-plugins
```